In an `auth.issuers` entry, `issuer_url` and `jwks_file` decide where a self-hosted Claude Managed Agents server obtains an OpenID Connect issuer's signing keys. `issuer_url` has to be identical to the `iss` claim in the issuer's tokens. The server fetches keys from that host and from the `jwks_uri` host named in the issuer's discovery document, so restricted networks need to allow outbound connections to both. When `jwks_file` holds the path of a JSON Web Key Set file, the keys come from that file and the issuer is never contacted.